Copying the argument order from an add-member call is an easy mistake when editing Claude Platform workspace membership in Python. Adding with `members.add` starts from the workspace ID. Changing a role or removing someone starts from the user ID, and the workspace is passed by keyword:

```python
import anthropic

client = anthropic.Anthropic()
members = client.organization.workspaces.members
user = "user_01WxYzAbCdEfGhJkMnPqRsTu"
ws = "wrkspc_01JwQvzr7rXLA5AGx3HKfFUJ"

members.update(user, workspace_id=ws, workspace_role="workspace_admin")
members.remove(user, workspace_id=ws)
```

These Anthropic SDK methods, `members.update` and `members.remove`, go through the Admin API and run only with Admin API credentials.